Reading the prefix of a Claude model ID on Amazon Bedrock's `bedrock-runtime` endpoint tells you how the request is routed. A geographic prefix such as `jp` (Japan) or `au` (Australia) gives guaranteed data routing through specific regions, which is a regional endpoint. The prefix `global` gives dynamic routing aimed at maximum availability, which is the global endpoint. Confirm which endpoint types your particular model offers before choosing a prefix.